Three new hires join a marketing team on Monday, and the operations coordinator wants a tool that shows who already works on the campaign plan in Zoom and then adds the newcomers. In the Zoom Docs API, both steps use a single path with two different methods:

```
GET  /docs/files/{fileId}/collaborators
POST /docs/files/{fileId}/collaborators
```

GET lists the collaborators of a file, under the operation ID `ListCollaborators`. POST adds collaborators for a file, under the operation ID `AddCollaborators`. The tool puts the plan's identifier in place of `{fileId}` and prefixes the path with the base URL `https://api.zoom.us/v2`. The Zoom plugin's reference in Anthropic's knowledge-work-plugins repository lists both under the Collaborator tag and advises checking the Zoom API Hub operation page for exact scopes before implementation.